**Code execution, Agent Skills, programmatic tool calling and the Files API**

Code execution, Agent Skills (Messages API), programmatic tool calling and the Files API share one availability pattern. All four are generally available on the first-party Claude API, Claude Platform on AWS and Microsoft Foundry, and none is supported on Amazon Bedrock or Google Cloud Vertex AI. Foundry has two hosting options, and these features work only on Hosted on Anthropic deployments. A Hosted on Azure deployment returns a 400.